At a coding club, a mentor is preparing a first Java exercise for a pub-quiz question checker. The exercise should show the smallest complete question that can be put to Claude, with each line explained.

In the Anthropic Java SDK, a request is a `MessageCreateParams` object from the package `com.anthropic.models.messages`, assembled with a builder:

```java
import com.anthropic.models.messages.MessageCreateParams;

MessageCreateParams params = MessageCreateParams.builder()
    .model("claude-opus-5-6")
    .maxTokens(16000L)
    .addUserMessage("What is the capital of France?")
    .build();
```

The `.model("claude-opus-5-6")` call chooses the model by its id. The `.maxTokens(16000L)` call is written with a `long` literal, which is why the number ends in `L`. The prompt goes in through `.addUserMessage(...)`, and `.build()` finishes the object. It is then sent with `client.messages().create(params)`.

One import needs care: `com.anthropic.models.beta.messages` also defines a `MessageCreateParams`, and that one belongs with `client.beta().messages()`.